**Plan cache positions before opening a thread**

Imagine a first request whose messages hold a long document followed by a question. Marking the document, which comes before the last block, gives caching that lasts through later turns of a Claude API message thread (beta header `message-threads-2026-08-12`). Marking the final block writes the cache on that request. Choose before sending, since continue requests can't resend old messages and so offer no means to shift or delete a mark. Each mark is a `cache_control` breakpoint.